The AWS API MCP Server is a listing in the Claude marketplace on claude.com, found at https://claude.com/marketplace/plugins/aws-api-mcp-server. Its page carries an "Add to Claude" link for adding the server to Claude. What the server does is let AI assistants manage AWS resources, and it does so by using AWS CLI commands, meaning commands of the AWS command-line interface.